**Proxies, log filters and test stubs that look for the API key**

Anything between your program and the Claude API that looks for the API key deserves a check before you upgrade to the Anthropic SDK or `ant` CLI releases for API version `2026-10-21`. That includes proxies and gateways that read or set the key header, along with your own middleware, log filters and test stubs that read it. These releases send `Authorization: Bearer <key>`, so components written around `X-Api-Key` should switch to `Authorization`. For a proxy or gateway, the alternative is to put the key into `X-Api-Key` yourself.